**Default worklist order in the support-desk as-tool plan**

The default worklist in the single-agent-loop-kit's support-desk as-tool plan (2026-10-09) had four items, each with its share of traces:

1. Merge `orders` and `shipping` into one subagent (56%).
2. Fold `returns` into a skill plus tools (25%). Being the first fold, it also turns the router into the main agent.
3. Fold `account` (15%).
4. Call `diagnostics` as a tool with a structured result (12%).